**The Databricks Genie Connector for Claude: An Overview**

Databricks Genie is available to Claude through a connector listed on the Claude marketplace. The listing states the connector's aim in one line, "Ground your agent in Genie's trusted data insights," and describes it as exposing Genie as an agentic analytics tool over MCP, the protocol through which Claude reaches the connector's tools.

The work is divided between the two systems. Claude's part is to send a question in natural language. Genie then searches the enterprise's data, both structured and unstructured, and writes SQL. The answer it returns is grounded in the Genie ontology and carries deep links that lead back to the Databricks sources it cited, so a reader can follow a claim to the place it came from.

Access is bounded by Unity Catalog permissions. According to the connector's listing, these permissions are always enforced, with the result that users and agents can query only the data they are allowed to access. The rule names agents alongside users, so it covers the case in which Claude is the one sending the question.

How the exchange appears on screen depends on the client, meaning the application in which the connector is used. A client that supports MCP Apps renders an interactive View inline. That View shows three things: Genie's progress, its visualizations and its results. The inline View is described for clients with MCP Apps support specifically, so that support is the condition for seeing it.